After every release, Tomás, a backend developer at a ticketing company, opens his error tracker and tries to work out which crashes belong together and which deploy caused them. His project has `@sentry/*` packages in its dependencies.

The server that fits is Sentry MCP. An MCP (Model Context Protocol) server connects Claude to an external service, and the claude-automation-recommender skill, part of the claude-code-setup plugin in anthropics/claude-plugins-official, lists this one in its MCP reference as best for error tracking and debugging. The reference recommends it in four cases:

- Sentry is configured, shown by `@sentry/*` in dependencies.
- Production debugging, to investigate errors.
- Error patterns, to group similar issues.
- Release tracking, to correlate deploys with errors.

Tomás meets the first case through his dependencies, and the last two describe his routine after each release.